# Interview practice: what each Claude admin control leaves undone

These prompts cover three betas released on November 5, 2026. A strong answer names the organization type and the limit of the control.

**"An API key was pasted into a public forum. What narrows the damage?"**

The Claude Console IP allowlist is the relevant control. Once an organization set it up, requests from addresses missing from the list were refused, which limited where a leaked key could be used. A good candidate adds two details. The refusal applied to covered services, so coverage needs checking. The list held up to 1,000 entries per organization, each an IPv4 address, an IPv6 address, or a CIDR range.

**"An employee left a laptop on a train. Does signing them out everywhere remove them?"**

It does not. For Claude Enterprise (claude.ai) organizations, the Admin API gained a request, sent with a beta header, that signed a member out of Claude everywhere. The person stayed a member and could sign in again. The request also did not end everything, so the candidate should say they would look up what remains active.

**"How would a script learn the organization's Security posture, and whether an attestation changed?"**

These are two reads from the Compliance API, both for Claude Enterprise organizations. Current results came from one endpoint:

```
GET /v1/compliance/organizations/{organization_id}/security_posture
```

History came from the Activity Feed, which recorded changes to attestations made on the **Security posture** page in claude.ai **Organization settings**.

**Common slip.** Candidates often place all three in one kind of organization. The allowlist was configured in the Claude Console, while the other two were for Claude Enterprise.